The booking tool of a music school, written in Ruby, asks Claude to write lesson recaps. A few requests use `extra_headers: {"x-api-key" => nil}` so they leave without a key, and the developer also wants a visiting teacher's recaps to go out under that teacher's key.

With the Ruby SDK for Claude API version `2026-10-21`, the key travels as `Authorization: Bearer <key>`, so setting `"x-api-key"` to `nil` no longer keeps it off a request. Both needs are met through `"authorization"`:

```ruby
# Keep the key off a request
extra_headers: {"authorization" => nil}

# Send another key with one request
extra_headers: {"authorization" => "Bearer #{other_key}"}
```

The other key does not belong in `"x-api-key"`. Where the old `nil` was there only to send an authentication token by itself, delete it, because a `nil` `"authorization"` would drop the token.